**Q: I run a customer-facing chat product, and 529s from the Claude API show up in waves. What options do I have?**

You have four. Start with exponential backoff: retry the failed call and lengthen the pause after each attempt. Second, put a queue in front of the API so requests wait their turn instead of all going out together. Third, spread requests over time where the work allows it. Fourth, consider sending the call to a different model; Haiku is often less loaded.

These measures can be combined. A 529 Overloaded response (`overloaded_error`) means that API demand is high or service capacity has been reached, and the condition is temporary.